Deciding who may reach Anthropic's human support team on a Claude Enterprise plan is done with support contacts. Telling members which colleague or in-house team to ask about seats, access, and organization-managed features is a different job, handled on Team and Enterprise plans by a separate setting named the internal help contact. An Enterprise organization that wants to control access to Anthropic's human support uses support contacts for that, not the help contact.